**`$.clock.every` and `timer.cancel()` in a Claude Code mod**

`$.clock.every(1000, callback)` starts a repeating one-second timer in a Claude Code mod, and `cancel()` on the returned timer stops it. This JavaScript hook handles `/countdown`: `e.args` holds the text typed after the command, `$.ui.toast` shows a message at zero, and returning `{}` prints nothing in the transcript. The file contains only the hook and does not register the command.

```javascript
export function register(on) {
  on('command.run', { command: 'countdown' }, async ($, e) => {
    let left = Number(e.args)
    const timer = $.clock.every(1000, () => {
      left -= 1
      if (left === 0) {
        timer.cancel()
        $.ui.toast('Time is up')
      }
    })
    return {}
  })
}
```